# On-call runbook: fix the request or contact an admin

This runbook is for a service that calls the beta Claude Messages API with MCP servers and also resumes paused responses. It sorts four error codes by who can resolve them.

## Resolved by changing the request (HTTP 400)

1. **`mcp_server_name_invalid`.** A server name is unacceptable to the model. Search the whole request for it, including the `mcp_servers` list and any `mcp_tool_use` blocks. Rename every occurrence and retry.
2. **`resumption_token_invalid`.** The API found `resumption.token` malformed or not issued by Anthropic. Compare what the service sent with the token in the paused response. The token has to go back unchanged.
3. **`resumption_request_changed`.** Start with the error message, because it identifies the first field that differs from the paused request. Put back the value that the paused request used. The same code is raised when the appended blocks are not the complete blocks returned before the pause, in which case the remedy is to send those blocks in full.

## Caused by an organization setting (HTTP 403)

4. **`organization_mcp_servers_disabled`.** MCP servers were switched off in the Console by an admin of the organization, and as a result `mcp_servers` is unavailable to the request. Renaming a server addresses a different error and does not apply here. Raise the matter with an organization admin.

The two MCP codes are easy to confuse during an incident. The 400 points at a name inside the request, and the 403 points at a Console setting for the organization.